**We've decided to adopt browser use. What are our options for the integration itself: build, borrow, or something in between?**

Three routes exist for Claude's browser use tool (`browser_toolset_20260801`).

- **SDK class:** The Python and TypeScript SDKs include a browser toolset class. It is in beta.
- **Partner integration:** You can begin from an integration that a partner provides.
- **Your own handling:** Your code can process the member tool calls, such as `navigate` and `left_click`, and return the results itself.

The recommended starting point is the SDK toolsets or a partner's integration. The beta label applies to the SDK class, while the tool itself is stable on the Claude API. Browser use remains a client toolset, so the actions do not run on Anthropic's side.